**Get, Update and Archive Workspace**

Get Workspace, Update Workspace and Archive Workspace are the Claude API Organization endpoints for working on one workspace, selected by its `workspace_id`. Get Workspace retrieves it with `GET`. Update Workspace changes it with a `POST` to that same path. Archive Workspace also uses `POST`, but on the `/archive` subpath, and it archives the workspace.

```
GET  /v1/organizations/workspaces/{workspace_id}
POST /v1/organizations/workspaces/{workspace_id}
POST /v1/organizations/workspaces/{workspace_id}/archive
```